**"invalid token" on reconnection in a Zoom Meeting SDK bot**

"invalid token" during reconnection is the symptom that the Zoom plugin's Meeting SDK Bot (Linux) guide ties to an OBF ("on behalf of") token expiring mid-meeting. The guide says to fetch a fresh token in `attemptRejoin()` before rejoining, to monitor expiration through `expire_in` in the API response, and to request longer-lived tokens, up to a maximum TTL of 7200 seconds (2 hours). Its sample `attemptRejoin()` leaves the refresh call as a TODO.

```cpp
if (isOBFTokenExpired()) {
    cout << "[RECONNECT] OBF token expired, fetching new one..." << endl;
    // TODO: Call REST API to get fresh OBF token
}
```